**`BetaURLContext` and the URL: what a policy receives**

`BetaURLContext` is the type of the first argument that the Python and TypeScript SDKs pass to a URL policy in Claude's beta browser toolset. It is the context of the call. The second argument is the URL, exactly as Claude wrote it. The SDK calls the policy before your driver's `navigate` method. Returning nothing lets the URL through. Raising `ToolError` (throwing it in TypeScript) refuses it: `navigate` doesn't run, and Claude reads the message. `is_allowed` below is your own URL test.

```python
def url_policy(context: BetaURLContext, url: str) -> None:
    if not is_allowed(url):
        raise ToolError(f"blocked: {url} is not on an allowed host")
```